A volunteer revives an abandoned open-source plugin that drafts replies for a community library's help desk. Its settings screen has a dropdown of Claude models, and none of the choices works against the Claude API. Switching between the two entries that share a name makes no difference.

Every option was retired in 2025 and is no longer available. Both Claude Sonnet 3.5 versions, `claude-3-5-sonnet-20241022` and `claude-3-5-sonnet-20240620`, were retired on Oct 28, 2025. Claude Sonnet 3 (`claude-3-sonnet-20240229`), Claude 2.1 (`claude-2.1`) and Claude 2.0 (`claude-2.0`) were all retired on Jul 21, 2025.

Those dates cover the Claude API, Claude Platform on AWS, Claude Models on Google Cloud (Anthropic managed) and Microsoft Foundry. Amazon Bedrock and Google-managed Google Cloud models run on separate schedules.

The volunteer should delete all five entries and offer a current model such as Claude Sonnet 5.6 (`claude-sonnet-5-6`).